Kenji wrote a script that posts build results into the Claude Code session that launched it. It works on his Mac, but on a colleague's native Windows PC the connection closes and nothing arrives.

The script skips the auth line. Claude Code exports a token for the session's inbox socket, the endpoint for cross-session messaging, as the `CLAUDE_CODE_MESSAGING_TOKEN` environment variable. A script posting to its own session's socket can open its connection with this first line, replacing `<token>` with that variable's value:

```json
{"type":"auth","token":"<token>"}
```

On macOS and Linux, including WSL 2 (v2.1.224 or later), the line is optional. On native Windows (v2.1.234 or later) it is required: Claude Code closes any connection whose first line isn't a valid auth line and delivers nothing from that connection. Kenji adds the line to the script.